Nadia, a data analyst, learns that her organization's plugin library lives on claude.ai. There's no repository or URL to paste, yet she wants those plugins available in Claude Code.

The `--claudeai` flag of `claude plugin marketplace add`, which requires Claude Code v2.1.273 or later, reads the argument as the name of a marketplace hosted on claude.ai instead of a source. A marketplace is a place plugins are installed from. She finds the name in the `From claude.ai:` section of `claude plugin marketplace list`, then runs:

```bash
claude plugin marketplace add --claudeai claudeai-organization-library
```

With `--claudeai`, the command refuses `--scope` and `--sparse`. The marketplace is hosted for her account rather than declared in a settings file, so Nadia can't share it with teammates through a project's `.claude/settings.json`.